A mapping developer named Henrik has a remote MCP app whose widget draws hiking trails. One tool fetches trail outlines and another fetches thumbnails. Only the widget has any use for them, yet both show up among the tools that Claude sees. He wants them kept for the widget alone.

The directory checklist in the `build-mcp-app` skill (`mcp-server-dev` plugin, anthropics/claude-plugins-official) calls these helper tools: widget-only tools such as geometry or image fetchers. For a submission to the Claude connector directory, each one must carry this setting:

```
_meta.ui.visibility: ["app"]
```

The setting exists so that helper tools don't appear in Claude's tool list. Since the checklist describes every item as a hard review criterion, Henrik adds it to both fetchers before he submits.